**Q: Sanity check: for a 7-day moving average the frame should say 6 PRECEDING, not 7, because the current row counts. Correct?**

Correct, and the `sql-queries` skill in Anthropic's data plugin writes it that way. Its `moving_avg_7d` example averages `revenue` over `ROWS BETWEEN 6 PRECEDING AND CURRENT ROW`, ordered by `date_col`, which spans six earlier rows plus the current one. The skill pairs this with a running total, which uses `SUM` and opens the frame all the way back with `UNBOUNDED PRECEDING`.

```sql
SUM(revenue) OVER (ORDER BY date_col ROWS BETWEEN UNBOUNDED PRECEDING AND CURRENT ROW) as running_total
AVG(revenue) OVER (ORDER BY date_col ROWS BETWEEN 6 PRECEDING AND CURRENT ROW) as moving_avg_7d
```